**Generated files in the Claude Compliance API**

A generated file is a file that the assistant created via tool use. The Claude Compliance API covers these files with two GET endpoints that share a base path, one for a description of the file and one for its contents.

```
GET /v1/compliance/apps/chats/generated-files/{claude_gen_file_id}
GET /v1/compliance/apps/chats/generated-files/{claude_gen_file_id}/content
```

The first endpoint, titled "Get Claude-generated file metadata", returns information about the file and nothing more. Its response does not carry the file's bytes. The second endpoint, titled "Download a Claude-generated file", adds `/content` to the path and downloads the file's binary content.

The metadata endpoint answers with a `GeneratedFileRetrieveResponse` object, which has seven fields: `id`, `claude_chat_id`, `created_at`, `filename`, `md5`, `mime_type` and `size_bytes`. Two of them are typed as plain strings and always hold a value. These are `filename`, the display name of the generated file, and `id`. Each of the remaining five fields can be null.

The `id` field holds the generated-file ID, which is described as opaque. Anthropic's API reference illustrates its form with the example `claude_gen_file_abc123`. With that example ID in place of the path parameter, the pair of requests reads as follows:

```
GET /v1/compliance/apps/chats/generated-files/claude_gen_file_abc123
GET /v1/compliance/apps/chats/generated-files/claude_gen_file_abc123/content
```

A caller who wants the file's name or ID sends the first request, and a caller who wants the file itself sends the second.